An app that processes shared-screen frames itself, for recording, effects or computer vision, needs an object to which the Zoom Video SDK can deliver those frames. Two callbacks are involved, one for frame data and one for the stream's status:

```cpp
void onRawDataFrameReceived(YUVRawDataI420* data) override
void onRawDataStatusChanged(RawDataStatus status) override
```

Both are overridden in a class that inherits from `IZoomVideoSDKRawDataPipeDelegate`. This pattern appears in the Windows screen-share subscription guide of the video-sdk skill, which belongs to the Zoom plugin stored at `partner-built/zoom-plugin` in the anthropics/knowledge-work-plugins repository on GitHub.